**Structure of the claude-for-manufacturing downtime record**

The downtime record, which `breakdown-diagnosis` hands to `daily-production-report` in the claude-for-manufacturing plugin, is the shape of the MES (manufacturing execution system) downtime export plus diagnosis fields. Its contract says it is "deliberately not a richer object". The fields fall into two groups. Those describing the stoppage itself are identical to an export row. Those describing the diagnosis are additive only, meaning they are added on top of the export's shape.